After upgrading her company's machines, Ingrid, an infrastructure administrator, saw some Claude Code sessions fail, others hang, and a few answer from an unexpected model. Her gateway didn't yet offer the newest models.

In Claude Code 2.1.354 (December 21, 2026), the self-hosted runner's default Opus and Sonnet changed. Without access or quota, sessions can fail, hang or switch model. Ingrid sets both `ANTHROPIC_DEFAULT_OPUS_MODEL` and `ANTHROPIC_DEFAULT_SONNET_MODEL` to models that she can serve.

Those two variables leave a gap: they don't cover a session that is sent `claude-opus-5-6` (Claude Opus 5.6) by name. If the gateway lacks that model, she either adds it to the gateway or sets a fallback in the runner's settings:

```json
{
  "fallbackModel": ["claude-opus-5-5"]
}
```